Rafael has finished and tested the Claude integration for his employer's fleet-maintenance software and wants it publicly listed. He isn't sure where it goes or whether he is allowed to send it. His company is on a Claude Enterprise plan, where he is a regular member.

Submissions to the Claude directory go through the developer portal:

```
https://claude.ai/directory/manage
```

Two things are submitted there: the plugin, which is the package built for people who use Claude, and its MCP server, submitted as a connector.

Anyone on a paid Claude plan can submit, but on Team and Enterprise plans an Owner submits. Rafael therefore hands the submission to an Owner in his organization. A solo developer on a paid plan other than Team or Enterprise could submit from the same portal personally.